**Q: Is there ever a point in sending `user.interrupt` to a Claude Managed Agents session that's already idle? Mine runs on a self-hosted environment and seems stuck with no error.**

Normally an interrupt against an `idle` session is a no-op, but your situation may be the exception. On a self-hosted environment, a worker can claim a work item and then fail it, for instance because of a memory-store mount error. The session is then left `idle` with `stop_reason: requires_action`, and no error event appears.

In that state, `user.interrupt` re-queues the work so that the next worker claim picks it up. In TypeScript:

```ts
await client.beta.sessions.events.send(sessionId, {
  events: [{ type: 'user.interrupt' }],
});
```